The analysis documentation template in the `/validate-data` skill of Anthropic's Data Analyst plugin has a Data Sources part and a Definitions part. Each table carries an "as of" date, and each file notes where it came from. Definitions state exactly how a metric is calculated, exactly how segment membership is determined, and the start date, end date and timezone of the time period.

```markdown
### Data Sources
- Table: [schema.table_name] (as of [date])
- Table: [schema.other_table] (as of [date])
- File: [filename] (source: [where it came from])

### Definitions
- [Metric A]: [Exactly how it's calculated]
- [Segment X]: [Exactly how membership is determined]
- [Time period]: [Start date] to [end date], [timezone]
```